**I read that `cma-server` never runs an agent's tools, so I've marked the server as free of agent-authored code in my threat model. Safe assumption?**

It needs an exception. In self-hosted Claude Managed Agents, `cma-server` indeed never runs an agent's shell or file tools, because workers run those in your sandboxes. Dynamic workflows are a separate path. With that feature, agents write scripts that execute in the server's own process, outside any sandbox, so your worker containers don't contain them.

Workflows are on by default, which means the exception applies without anyone turning the feature on. Review how workflows run on your server, and update the threat model to count the server process as a place where agent-written scripts execute.